**Teammate says `response_inclusion` is a token-saving switch. True?**

*He wants it on our cost-reduction list for Claude web search, and I'm not sure it belongs there.*

It doesn't belong there. On `web_search_20260318` and later, `"response_inclusion": "excluded"` makes the Messages API response smaller by removing nested search blocks that a completed code execution call in the same response consumed. Token usage is unaffected, because Claude reads the output of the code and not those nested blocks.

The feature that reduces token use on search-heavy requests is dynamic filtering, available with `web_search_20260209` and later on Claude 4.6 and later models and Claude Mythos Preview. There, Claude runs code that filters search results before they reach the context window.